To take the Claude button out of Outlook on Windows or Outlook on the web, start from All Apps on the ribbon or More Apps on the navigation bar and choose Add apps. Manage your apps lists what is installed; find Claude, open More options, and pick Remove. That uninstalls Claude for Outlook. Users of classic Outlook may see Get Add-ins where others see Add Apps, according to their version or account type. That button leads to the Add-Ins for Outlook dialog, which is then the place to remove it.